**Q: For intentional infliction of emotional distress, I figured the claim-chart template would demand proof that the defendant actually meant to cause distress. Is that the only route?**

No, recklessness also fits. The template in the claim-chart skill of Anthropic's litigation-legal plugin states the second element as intent to cause, or reckless disregard of the probability of causing, severe emotional distress. The baseline comes from Restatement (Second) of Torts § 46 and has four elements in total:

1. Extreme and outrageous conduct
2. Intent to cause, or reckless disregard of the probability of causing, severe emotional distress
3. Severe emotional distress
4. Actual and proximate causation

Your jurisdiction's pattern jury instruction or statute controls over this baseline.